**A coworker had Claude click through an app straight from the Claude Code terminal. I'm on Windows and assumed I just had to enable the same server. Why can't I find it?**

The Claude Code CLI supports computer use on macOS only (version 14 or later), so `/mcp` on Windows has no `computer-use` server to enable. Use computer use in the Desktop app instead, which runs on both macOS and Windows. It's the same capability, letting Claude open apps and control the screen, but you switch it on differently: Desktop has a toggle in Settings, whereas the CLI on a Mac has you enable `computer-use` in `/mcp`.